Success alone doesn't prove that a Claude request ran fast. Imagine a call that sets `speed: "fast"`, returns normally, and reports `"standard"` in `usage.speed`. That is the expected result when the target is Claude Opus 4.6, which doesn't support fast mode, and the `fast-mode-2026-02-01` beta header is included. Moving the same call to Claude Models on Google Cloud (Anthropic managed) turns the quiet downgrade into a `400` error, and the header makes no difference there.